When an upload in a Claude Enterprise organization doesn't name a marketplace, it lands in an organization-owned `manual` plugin marketplace, where `manual` marks a marketplace filled by uploads. This default destination is called the organization's library marketplace. It comes into being with the first item placed in it, so an organization that has never put anything there will not see it in the Plugins API response from `GET /v1/organizations/plugin_marketplaces`. Once created, it is listed.